Gateway users of Claude Code's research-preview agent view hit a mismatch before v2.1.203: a background session inherited the API key from their shell but lost the gateway address exported next to it. The fix forwarded the address to sessions dispatched from that shell into that same directory, provided the supervisor process shares the gateway environment. The variable in question is `ANTHROPIC_BASE_URL`. In the same version, each session's worker process started receiving the `PATH` of the shell that dispatched it.